Less engineering or more safety is the trade facing anyone who hosts Claude's tool-calling scripts instead of using Anthropic's managed service. Control doesn't settle it, since both self-hosted options for programmatic tool calling leave the environment entirely in the developer's hands. The option that barely changes the application, while letting untrusted code run unsandboxed, is client-side direct execution. The option that is safe, at the price of a system that is complex to build and maintain, is self-managed sandboxed execution.